**Q: My Claude Code session suddenly had a name I never typed. Where did that come from, and can I pick my own?**

Claude Code did that itself. After plan mode (the planning mode that you cycle into with **Shift+Tab**), Claude automatically names the session based on what you're working on. If you'd rather choose the name, set it upfront by passing the `--name` flag when you launch the session from the CLI:

```
claude --name "auth-refactor"
```

That command starts a Claude Code session called `auth-refactor`; replace the quoted text with whatever name suits your task.